**Seeing Claude's reasoning in an API response**

The step-by-step reasoning that Claude produces before an answer, known as extended thinking, can be read in the same API response as the final text. On Claude Opus 5, thinking is adaptive and on by default, and a developer who wants to see the reasoning text adds one key to the `thinking` parameter: `display`, with the value `"summarized"`. With the Python SDK, where `client` is `anthropic.Anthropic()`:

```python
response = client.messages.create(
    model="claude-opus-5",
    max_tokens=16000,
    thinking={"type": "adaptive", "display": "summarized"},
    messages=[{"role": "user", "content": "Compare these two options."}],
)
```